**Is there a single Mythos version I can use with effort no matter how I reach Claude through Bedrock?**

Claude Mythos 5.1 is the one that appears in all three Bedrock effort lists. The other versions depend on the route:

| Route | Claude Mythos models listed for effort |
| --- | --- |
| Amazon Bedrock, Messages API | 5.1, 5 |
| Amazon Bedrock, Managed Agents | 5.2, 5.1 |
| Amazon Bedrock (bedrock-runtime), Messages API | 5.2, 5.1 |

Claude Mythos 5 is therefore listed only for the Amazon Bedrock Messages API, and that same list is the one without Claude Mythos 5.2. Effort governs how many tokens Claude spends; Messages API requests set `output_config.effort`, while Managed Agents sets `effort` on the agent's model object or in a session's model override.